An event producer asks his developer for a live list of which panelists in a Zoom call have a camera feed that their tool could pull right now. The March 2026 notes in the Zoom plugin's RTMS manual WebSocket example (anthropics/knowledge-work-plugins) describe two events, new at that time, for this purpose: PARTICIPANT_VIDEO_ON, value 8, and PARTICIPANT_VIDEO_OFF, value 9. They tell a client which participants currently have subscribable camera streams.

In the example these are event types inside an EVENT_UPDATE message (`msg_type` 6) on the signaling WebSocket. The handler keeps a set of user IDs per stream in the `activeVideoUsers` map:

```javascript
case 8:  // PARTICIPANT_VIDEO_ON
  for (const participant of participants) {
    const set = activeVideoUsers.get(streamId) || new Set();
    set.add(participant.user_id);
    activeVideoUsers.set(streamId, set);
  }
  break;
case 9:  // PARTICIPANT_VIDEO_OFF
  for (const participant of participants) {
    activeVideoUsers.get(streamId)?.delete(participant.user_id);
  }
  break;
```